**Making the retention value `0` take effect**

A workspace retention value of `0`, written to protect idle sessions' `/workspace` after a self-hosted Claude Managed Agents restore, applies only if sandboxes are started the right way. Workers go first. Kubernetes operators avoid scaling up the dispatcher early and avoid `helm rollback`, which can push the value back up. They run `helm upgrade` for every sandbox chart release, repeating it with `--force-conflicts` when the only conflict concerns `.spec.replicas`. On Docker Compose, `docker compose start` would leave the earlier value in force, so the command to use is:

```
docker compose up --build -d
```